Fetching one result more than the page size is a way to learn whether another page of FHIR search results exists. If the query returns more than `_count` items (the requested number per page), more data remains, and the extra item is cut off so that the page keeps its requested size. The Python example in the pagination reference of the `fhir-developer` skill, shipped in Anthropic's Claude for Healthcare plugin, works this way and stores the answer in `has_more`.

```python
results = db.query_patients(name=name, limit=_count + 1, offset=_offset)
has_more = len(results) > _count
results = results[:_count]
```